A deployment job has to create an MCP tunnel on Claude Platform, register a CA certificate, and later rotate the tunnel token. The same job may list or get tunnels, reveal the token, and archive tunnels or certificates. One Workload Identity Federation scope covers all of these MCP tunnels API calls, and the Claude Console's create-tunnel modal window locks it on any rule created there. The value for the rule's `oauth_scope` is `workspace:manage_tunnels`.